Beyond designing questions, the Ninout connector lets users configure four kinds of form features through Claude: AI-assisted input support, external data lookups, webhook notifications, and external service integrations. The connector is the official Claude marketplace plugin for Ninout, the platform behind Ask One, CREATIVE SURVEY, and Fan Fan Fan, and this configuration is done in conversation with Claude.